The Claude Code Action security review example ends its prompt by telling Claude to rate severity on five levels, CRITICAL, HIGH, MEDIUM, LOW or NONE, and to post detailed findings with recommendations. Three tools are allowed for this work: an inline comment tool, `gh pr comment` and `gh pr diff`. The expected output is a detailed security analysis with prioritized findings.

```yaml
claude_args: |
  --allowedTools "mcp__github_inline_comment__create_inline_comment,Bash(gh pr comment:*),Bash(gh pr diff:*)"
```